**After the tool search tool surfaces a deferred tool, should I remove `defer_loading` from it so Claude can keep calling it for the rest of the chat?**

You don't need to. When tool search finds a tool, the result holds a `tool_reference` block, a pointer to the tool by name. The Claude API expands these pointers into full definitions wherever they occur in the conversation history, including old turns. Claude can therefore call a previously discovered tool again without running a second search. Your part is to preserve the history: on every next request, send the assistant's content back exactly as you received it, with its `server_tool_use` block (the search call) and its `tool_search_tool_result` block (the search results) still in place.